Mr. Oyelaran wants practice with AI, but he has no spare hours for made-up assignments while next week's lessons remain unplanned.

The "Differentiated materials challenge" in Claude Academy's "AI Fluency for K-12 Educators" course uses real work. Teachers create material they will actually use in an upcoming lesson, such as a read-aloud with discussion questions, a leveled text, a math station, a visual support, a practice set or a center activity.

Its stretch goal is a student-facing-quality product: a lesson guide, center, project or worksheet with clear directions, objectives, scaffolds and a check for understanding. The teacher runs the Description-Discernment loop (describe what is wanted, judge the AI's response, describe again) until the product is something they would stand behind. Mr. Oyelaran picks next week's fractions practice set and builds it into a finished worksheet.